An engineer at an online cooking school plans to let everyone enter a video class first and then promote the chef to be in charge once the class is running. She is sketching code to do the promotion.

With Zoom Video SDK she can drop that code. The authorization reference in the partner-built Zoom plugin for Claude states that host and co-host status is determined entirely by `role_type` in the JWT (the signed JSON Web Token each user joins with), not by runtime API calls. It says there is no need for `makeHost()` or `makeManager()` calls.

The decision moves to the moment the server signs each token. The chef's token carries `role_type` 1, and each student's token carries `role_type` 0, which makes them participants. A chef who is the first to join with `role_type` 1 becomes host.